**Q: After our first-ever upload with the Claude Enterprise Plugins API, a marketplace appeared that nobody remembers making. Where did it come from?**

Most likely you're seeing your organization's library marketplace. It is the destination for uploads that don't name a marketplace, and it is created the first time something is uploaded to it. If your `POST /v1/organizations/plugins` request left the marketplace out, the plugin went there, and that upload brought the marketplace into existence.

The library marketplace is owned by the organization, not by a member, and its source is `manual`, which means its plugins are uploaded rather than synchronized from Git. Later uploads that name no marketplace land in the same place. To confirm, look up the plugin's `marketplace_id` with `GET /v1/organizations/plugin_marketplaces/{marketplace_id}`.